**Reading `state` together with `disabled_reason`**

`state` is a string on every Claude API organization webhook endpoint (beta header `webhooks-2026-10-07`), and it takes one of two values: `enabled` or `disabled`. Its companion, `disabled_reason`, holds text only when Anthropic disabled the endpoint, and that text says why. In any other case the field is an empty string, as on this active endpoint (other fields omitted):

```json
{
  "state": "enabled",
  "disabled_reason": ""
}
```